**The operator just messaged me: "Added `roles` in the scope test, Keycloak returned `invalid_scope`." Did I misconfigure the realm? It serves our self-hosted Claude Managed Agents deployment.**

That's a pass. When a Keycloak realm is the authorization server for a self-hosted Claude Managed Agents deployment's workload authorization grants, the operator's scope test adds the scope `roles`, and it must get `invalid_scope`. During setup, `roles` is one of the client scopes that you remove from the deployment's client, which keeps only `basic` before you add the MCP server's scopes. Had the result been anything other than `invalid_scope`, the test would have failed, and you'd need to fix that check and repeat every test.